**My understanding is that even the firmest reminder from invoice-chase stops short of accusing a chronic late payer. Is that right?**

Yes. In Anthropic's Small Business plugin, the invoice-chase skill gives customers scored `repeat-late` (paid late on more than 50% of invoices) the Firm tone, which is direct and states a deadline, with no warmth and also no accusation. The other two payment-history scores get softer treatment. A `good-payer` receives the Gentle tone, which is friendly, assumes the missed payment was an oversight, and opens with grace. An `occasionally-late` customer receives the Neutral tone, a professional and factual follow-up that passes no judgment.